Optibot Code Review is used in Claude Code by asking Claude for a review in natural language. The plugin's listing suggests prompts such as these:

```
review my changes with optibot
use optibot to compare my branch against main
run optibot review on this diff file
```

The three prompts correspond to reviewing local changes, comparing a branch with main, and reviewing a diff file.